Starting the next step of a modernization from the Code Modernization plugin's live progress pane (early access) always takes a person pressing Enter. The pane shows the next command under **Next**, but it does not execute that command or any other on its own. What it offers instead is a way to fill the prompt box with the command so that it can be sent by hand, and that button is labelled **put in prompt**.